**Keeping sessions for one group or for everyone**

Sparing one group from idle-session deletion in Claude Desktop on third-party (3P) takes a policy that outranks the group's other policies and gives `chatSessionRetentionDays`, `taskSessionRetentionDays`, and `codeSessionRetentionDays` the value `3650`. All three belong in it, because an omitted key leaves the earlier period in force. Sparing the whole organization takes the same value in the organization-wide settings, plus each group policy that touches any of those keys. Both changes are made in the Enterprise Admin Console, where the group-level policies are called per-group permission policies.